**Bash tool: model IDs beyond the Claude 4 generation**

The bash tool (`bash_20250124`) lets Claude ask an application to run shell commands via the Claude API. Apart from Claude 4-generation models, its supported list includes these IDs, grouped by family:

- Opus: `claude-opus-5`, `claude-opus-5-5`, `claude-opus-5-6`
- Sonnet: `claude-sonnet-5`, `claude-sonnet-5-5`, `claude-sonnet-5-6`
- Haiku: `claude-haiku-5-5`
- Fable: `claude-fable-5`, `claude-fable-5-1`, `claude-fable-5-2`
- Mythos: `claude-mythos-5`, `claude-mythos-5-1`, `claude-mythos-5-2`, `claude-mythos-preview`